Sofia, a marketing coordinator, added a plugin to Claude last week and still types long instructions by hand, because she doesn't know what it gave her or how to call it up.

Every Claude plugin she adds brings skills and commands she can use while working. To see the available skills from her plugins, she types "/" or clicks the "+" button. This works in chat and in Claude Cowork. Clicking any skill in the list shows its details, so she can learn what it does.

Cowork offers one more route. There she can run a plugin's command by typing it in this form, with the real plugin name and command filled in:

```
/plugin-name:command
```